**400 on the create request that carries my summary**

Q: Old thread hit the trigger, got a summary, built a new create request with the block. 400. I trimmed `context_management` because a fresh thread is tiny. Related?

A: Very likely. On a Claude API message thread with threshold compaction (beta), any request that contains a `compaction` block has to include the `compact_20260112` edit too, however short the conversation is. Omitting it produces a 400 error. Restore this field:

```json
"context_management": {
  "edits": [{ "type": "compact_20260112", "pause_after_compaction": true }]
}
```

Threads accept the edit only with `pause_after_compaction` set to `true` and no `instructions`; `trigger` is optional. Send the `message-threads-2026-08-12` and `compact-2026-01-12` beta headers as well, and keep the edit and headers identical on every request of the thread.